A release manager finds a ticket moved back from finished and wants to know who did it. He also reruns the same search across every project each morning. Canopy, the JIRA-like app specified in `prompts/canopy/BUILD_PLAN.md` in Anthropic's archived anthropics/riv2025-long-horizon-coding-agent-demo repository, defines an entity for each need.

The activity log records entries per issue. Each has the `userId` of the person who acted, an `action` such as "status_changed", "assigned" or "comment_added", and a `timestamp`. The optional `field`, `fromValue` and `toValue` give the changed field with its previous and new values, which is enough to reconstruct the move.

The morning search fits a saved filter, which holds a JQL-like string in `query`. Its `projectId` is null when the filter is global. `isShared` makes it visible to all users, and `isFavorite` marks it as a favorite.